Generating product taglines through an MCP (Model Context Protocol) server, Jamal wanted the client's model to return a bare list. His forced single-tool trick made him wrap the list in an object under an invented property name, because tool inputs must be objects with properties.

SEP-1577, Sampling With Tools, created 2025-09-30, sketched a simpler route as an out-of-scope follow-up, a `format` param on `sampling/createMessage`:

```typescript
format: {
  type: "json_schema",
  "schema": {
    "type": "array",
    "minItems": 5,
    "maxItems": 100
  }
}
```

Such a param would permit schema types that tool inputs reject, including a top-level array like this one of 5 to 100 items. SEP-1577 did not add it, so under that SEP Jamal keeps the single tool with `toolChoice` mode `"required"` and his wrapper property.